An online marketplace has services in several languages, and each team wrote its own code to resend requests that Claude declined. The platform lead wants one shared approach and needs to know what to search for in each codebase's SDK.

The Claude SDKs ship a beta refusal fallback middleware that retries a refused request on fallback models. Its name follows each language's conventions:

| SDK | Name |
| --- | --- |
| Python | `BetaRefusalFallbackMiddleware` |
| TypeScript | `betaRefusalFallbackMiddleware()` |
| C# | `BetaRefusalFallbackHandler` |
| Go | `betafallback.BetaRefusalFallbackMiddleware()` |
| Java | `BetaRefusalFallbackInterceptor` |
| PHP | `RefusalFallbackMiddleware` |
| Ruby | `Anthropic::BetaRefusalFallbackMiddleware` |

C# calls it a handler and Java an interceptor, and the PHP name has no `Beta` prefix. Two tools are outside the plan: neither the Rust SDK nor the `ant` CLI has the middleware.